**Questions and answers: how Claude Frontier Academy approaches training**

*What problem does Anthropic say the Academy addresses?*
Anthropic counts talent among the most pressing issues in AI implementation. It argues that an entire company can be transformed by a small team of high-agency people, provided they have the right skills and access to Claude.

*If a small team is enough, where is the difficulty?*
According to Anthropic, the hard part is developing people of that depth. It describes them as engineers with the highest level of AI fluency who can take Claude from an idea to a system in production.

*What experience is the training built on?*
Anthropic says the Academy comes out of its own deployments of Claude inside the world's largest enterprises and inside the professional services organizations that serve those enterprises.

*What standard are participants held to?*
The standard is that of Anthropic's own engineers, and participants learn in the same way those engineers do. The stated purpose is that they can lead the hardest Claude work and spread the skills across their organizations.

*Why is the Academy's first program called the Frontier Deployed Engineer Residency modeled on medicine?*
Anthropic uses the medical model for building expertise. A doctor learns from practicing physicians, trains on real cases and is assessed before practicing alone. In the same pattern, an engineer in the Residency learns from practitioners, practices on realistic cases and has their work assessed before earning the credential.